A wedding-planning site keeps a mixed list of notes and chat turns, and its PHP code picks out the turns for Claude by checking each object's class. Since the upgrade to the PHP SDK for Claude API version `2026-10-21`, that check finds nothing, and a helper further down throws a `TypeError`.

Both symptoms have one cause. `MessageParam` is now a union with one class for each role, and no object is a `MessageParam` any more. The test `instanceof MessageParam` is therefore false, and PHP throws a `TypeError` wherever a parameter type or a return type names `MessageParam`.

Write the three role classes in its place:

```php
// Before
function send(MessageParam $message): void {}

// After
function send(UserMessageParam|AssistantMessageParam|SystemMessageParam $message): void {}
```

All three classes live in the `Anthropic\Messages` namespace.